`search_clinical_trials` is a tool of the clinical trials MCP server, which the clinical-trial-protocol-skill in Anthropic's life-sciences repository requires. It searches by `condition` (such as "pancreatic cancer"), `intervention` (such as "pembrolizumab" or "CAR-T"), `sponsor` (such as "Pfizer" or "NIH") and `location` (such as "California" or "Boston"). The `status` option takes "recruiting", which is the default, or "active", "completed" or "all". The `phase` option takes "1", "2", "3", "4" or "early_phase1". `max_results` defaults to 25 and has a maximum of 100.